Telling a rate limit apart from a not-found error is a common need in Java code that calls Claude, and the Claude API Java SDK supplies separate exception classes for the purpose. A `catch` clause can name `RateLimitException` in one case and `NotFoundException` in the other, and `AnthropicServiceException` is available too. The package to import these and the SDK's other typed exceptions from is `com.anthropic.errors`.

```java
import com.anthropic.errors.*;
```